**Q: I assumed the ux-copy skill in Anthropic's Design plugin only kicks in when I type /ux-copy. Is that right?**

No. The slash command is one route, but the skill's description also lists ordinary phrases as triggers: "write copy for", "what should this button say?" and "review this error message". It names several activities as triggers too: naming a CTA (call to action), wording a confirmation dialog, filling an empty state and writing onboarding text.

So a designer who asks what a button should say, or who is working out the wording of a confirmation dialog, is doing something the skill is written to respond to. The skill lives in Anthropic's anthropics/knowledge-work-plugins repository on GitHub, at design/skills/ux-copy/SKILL.md.